A user who wants Claude's answers about Taiwan news to point back to the articles they came from needs Claude to search a news organization's own archive directly. The Claude marketplace offers this through a connector that queries the in-house database of Taiwan's CNA (中央社). Access is conditional: the user must first hold an active account under a registered subscription plan. The connector is named 中央社新聞 CNA TAIWAN NEWS, carries the tagline "Taiwan CNA news, sourced answers," and appears at claude.com/marketplace/plugins/cna-mcp.